Forced tool choice already fails with a 400 error on Claude Opus 5.5, and adaptive thinking is already always on there, so code that works on that model needs no rework on either point when it moves to Claude Fable 5.2. The Messages API usage and tool use patterns also stay the same, though retention, prices and default effort differ. The basic edit is to stop sending `claude-opus-5-5` and, in Python, set:

```python
model = "claude-fable-5-2"
```